# All plugin-delivered MCP tools blocked in Claude Desktop

Every MCP (Model Context Protocol) tool that comes from a plugin is blocked in Claude Desktop when plugin tool permissions are still written as a `{ "mcpServers": {…} }` record after October 7, 2026, 12:00 PM Pacific Time. Rewriting the value as an array of `{ "serverName", "tools": [{ "toolName", "permission" }] }` entries lifts the block. One caution applies: desktops older than 1.15200.0 ignore the array, so they enforce no tool locks. Release v1.40609.0 (2026-08-27) published the array and deprecated the record for the key `orgPluginSettings`.